**What the SCM connector of the Claude Code self-hosted orchestrator is designed for**

The SCM connector is a standing WebSocket connection from the orchestrator, the optional autoscaling process of a Claude Code self-hosted environment, to Anthropic's control plane. Its design purpose is to let hosted pre-session flows, such as the repository picker and the branch or ref resolver, reach a GitHub Enterprise Server host that's routable only from inside your network. The connector isn't available, so its flags should stay unset. Self-hosted environments are in public beta on Team and Enterprise plans.